Elena has just taken over a household from a retiring colleague and cannot yet recall who is in the family, how long they have been clients or how many accounts they hold. Running the `/pre-meeting` skill in Anthropic's Claude for Financial Advisors plugin gives her a prep document whose first numbered part, Client Snapshot, is a short table of those basics.

Its rows are the household's names and ages; the year they became clients and the date of the last review; total AUM (assets under management) across the number of accounts; the accounts themselves; and the risk profile or IPS (investment policy statement) target. Each account appears by masked number with its registration type, title and date opened, attributed to the system it came from. The template's example of a risk profile is "Moderate Growth — 70/30".